"Both Bedrock setups cover two Mythos models, so copy the config," reads a pull-request comment on a water-quality reporting tool. The config names the models whose replies may come back empty or cut short.

The count is right, but the pairs differ. The behavior is a classifier refusal in the Messages API: a safety classifier declines, and the response still arrives with HTTP 200 and `stop_reason` set to `refusal`. Amazon Bedrock lists Claude Mythos 5.1 and Claude Mythos 5 for it. Amazon Bedrock (bedrock-runtime) lists Claude Mythos 5.2 and Claude Mythos 5.1. Only Claude Mythos 5.1 appears on both.

A copied config would put Claude Mythos 5 on the bedrock-runtime side and leave out Claude Mythos 5.2. The fix is a separate entry per platform. Either way, the tool should inspect `stop_reason` before using the content and can send a refused request to another model.